**Our developers run Claude Code through Amazon Bedrock, and one team uses Microsoft Foundry. Where should I put the list of permitted models?**

Ship it through MDM or a managed settings file. That is the delivery route for the `availableModels` allowlist whenever Claude Code sessions use a third-party provider, which includes Amazon Bedrock, Microsoft Foundry, Google Cloud's Agent Platform, and Claude Platform on AWS. A file that permits the Sonnet and Haiku families looks like this:

```json
{
  "availableModels": ["sonnet", "haiku"]
}
```

On Bedrock, Agent Platform, and Foundry, an availability fallback can pick a replacement outside a prefix-matched list unless you also set `enforceAvailableModels` in managed settings.